Moving an agent to the `multiagent_20261001` type in Claude Managed Agents (beta) changes the agent, and sessions that already exist are left as they are. The new `multiagent` block, which holds the `subagents`, `workflows` and `advisor` settings, is used by sessions created after the update. The order of operations is therefore to update the agent first and create a session second. This migration from `coordinator` doesn't apply to Amazon Bedrock, where the block takes only the `coordinator` type.